Security posture attestations have a single point of entry: the Security posture page in claude.ai Organization settings, used by someone who is able to attest. An attestation is a person's recorded statement of how the organization stands on a recommended control. The Compliance API plays a different part. It reads attestations for security tools, and it cannot make them.